For a pottery studio's glaze-mixing helper in Java, the developer planned a step that edits each tool definition after the fact, adding a strict flag and a list of mandatory fields.

The Java SDK's tool runner (beta) makes that step unnecessary, because the definition it generates from an annotated input class is already marked for strict tool use. A class `CalculateSum` with two annotated `double` fields, `a` and `b`, produces:

```json
{
  "name": "calculate_sum",
  "description": "Add two numbers together",
  "input_schema": {
    "type": "object",
    "properties": {
      "a": { "description": "First number", "type": "number" },
      "b": { "description": "Second number", "type": "number" }
    },
    "required": ["a", "b"],
    "additionalProperties": false
  },
  "strict": true
}
```

Both fields appear under `required`, `additionalProperties` is `false`, `strict` is `true`, and Java's `double` is expressed as the JSON type `number`.